Letting Claude edit files and run filesystem commands like `mkdir`, `mv`, and `rm` without a prompt each time is possible in the Claude Agent SDK, as long as the paths sit inside the working directories. Paths outside those directories, protected paths, and recognized critical-path removals are not approved this way, and Bash commands that aren't filesystem operations still need normal permissions. The permission mode for this is `acceptEdits`.